Debugging a Claude Managed Agents (beta) session calls for two checks: did a tool fail, and did the session report an error? Tool failures frequently account for odd agent behavior, so review the tool results; in the Claude Console's session viewer (Developers and Admins only), the Inspector lists failures per tool under **Tools**. For the second check, look through the session's events for the type that carries errors, `session.error`.